**Q: Claude Managed Agents already handles hosting, so why would anyone still build on the Claude Agent SDK and host it themselves?**

Programmatic control is the reason. Claude Managed Agents supplies hosting, sessions and a UI out of the box, which makes it the first thing to consider for a customer-facing chat product. The Claude Agent SDK is the right choice for these cases:

- batch and job-shaped agents
- internal tools
- agents embedded in your own backend
- regulated environments where you have to own the infrastructure

If your agent matches one of them, build it with the Agent SDK, package it in a container, and run it on a host such as Docker, Modal or Kubernetes.